A product manager for a travel-planning agent spots an easy saving: change one line so that the agent runs on the cheapest Claude model. She asks her developer why that hasn't happened already.

The Claude Cookbook guide "Cost Optimization on the Claude API" calls this lever model selection and effort, and places it last of seven steps. It is the easiest lever to pull, but it directly constrains the intelligence of the product. The guide has builders first establish an eval and baseline, then work through prompt caching, input token management, agent-loop efficiency, output token management and the Batch API. After that, the task is to find the cheapest tier that still clears the quality bar. For the travel agent, a move from `claude-opus-5` to `claude-sonnet-5` or `claude-haiku-4-5` makes sense only if the cheaper model still clears that bar.